**Claude Agent SDK compared with Claude Code, claude.ai and Managed Agents**

The Claude Agent SDK exempts an application from preserved-thinking migration on two conditions together: the SDK manages the conversation history, and the system prompt given to it stays the same. Preserved thinking, on models such as Claude Opus 5.5, ties each `thinking` block to the `system` prompt, tools and messages before it, so a changing prompt matters. Claude Code, claude.ai and Claude Managed Agents carry no such condition: when one of them manages the history, there is nothing to migrate.